# How to Archive a Dream with curl on the Claude API

A dream is an asynchronous Claude API job that reorganizes a memory store. These steps hide a finished one from the default list of dreams. The Dreams API is in research preview, so its shapes may change, and archiving is irreversible.

**1. Get the dream's ID.** The endpoint has a single path parameter, `dream_id`, a string of the form `drm_...`. Store it in `DREAM_ID`.

**2. Check the status.** A dream that is still `pending` or `running` is rejected with a 400 error. Cancel it before continuing. Dreams that are `completed`, `failed` or `canceled` are ready.

**3. Send a POST with an empty body.**

```bash
curl https://api.anthropic.com/v1/dreams/$DREAM_ID/archive \
    -X POST \
    -H 'Content-Length: 0' \
    -H 'anthropic-version: 2026-10-21' \
    -H 'anthropic-beta: dreaming-2026-04-21' \
    -H "Authorization: Bearer $ANTHROPIC_API_KEY"
```

The API key travels as a bearer token. The endpoint's reference marks three headers as optional: `anthropic-version` (a string), `anthropic-beta` (an array of AnthropicBeta values) and `anthropic-workspace-id` (a string). The command above sets the first to `2026-10-21` and the second to `dreaming-2026-04-21`.

**4. Read the result.** Success is a 200 response whose body is the `BetaDream` object. The example response carries these top-level fields: `id`, `type` (with the value `"dream"`), `status`, the timestamps `created_at`, `ended_at` and `archived_at`, `error` (holding `message` and `type`), `inputs`, `outputs`, `instructions`, `model` (holding `id` and `speed`), `output_behavior`, `session_id` and `usage`.